**`usage`: four counts per eval row**

`usage` is the block of a Claude API response from which an eval runner takes its token counts. Each result row stores four of them: input tokens, output tokens, cache-read tokens and cache-write tokens. The alternative, estimating tokens from string length, is not accurate enough for an eval. Its error can be large enough to reverse a cost comparison, so that the more expensive of two variants appears to be the cheaper one.